Which method does a Java developer call for each thing a self-managed Model Context Protocol (MCP) client returns? To upload a resource as a file, use `BetaMcp.mcpResourceFiles(resource)`. To include a resource's content in a message to Claude, use `BetaMcp.mcpResourceContents(resource)`. Messages from an MCP prompt are reshaped by `BetaMcp.mcpMessages(messages)`. Tools that the tool runner, `client.beta().messages().toolRunner()`, should execute are supplied by `BetaMcp.mcpTools(tools, mcpClient)`. On Java 17 or later, adding `anthropic-java-mcp` beside the base Anthropic Java SDK provides these client-side MCP helpers.